Not every contract in a data room needs reading when the house or deal threshold limits review to contracts over a given value. Claude is directed to rank contracts by counterparty significance, or by stated value if that appears in the filename or metadata, and to work down from the top until it hits the threshold or runs out of documents in the category. The thresholds live in the practice CLAUDE.md and deal-context.md. This is Step 2, the materiality filter, of diligence-issue-extraction in the corporate-legal plugin of Anthropic's claude-for-legal repository.